**Endor Labs Agent Kit**

The Endor Labs Agent Kit is a plugin that provides Endor Labs workflow agents and setup for Claude Code. In the Claude plugin marketplace it appears under the identifier `ai-plugins`, and its description also calls it Endor Labs AI Plugins. Its focus is application security scanning, and the setup it provides centers on endorctl, the Endor Labs command-line interface (CLI).